**What moment does `created_at` mark on an assistant message?**

*I'm building a timeline from claude.ai chats exported with the Compliance API. I've been labelling `created_at` on Claude's replies as "started responding". Is that right?*

That label is wrong for assistant messages. In the `chat_messages` array that Get chat messages returns for a Claude Enterprise chat, the meaning of `created_at` depends on the message's `role`. On a `user` message, it records when the message was sent. On an `assistant` message, it records when Claude finished generating the message. For your timeline, "sent" fits user rows and "finished responding" fits assistant rows. The array is sorted by this same `created_at` field.